**Session budgets replace task budgets in Claude Managed Agents**

Session budgets are the way to cap spend in Claude Managed Agents; their amount is given in cents, so "500" means $5. They fill that role because task budgets, the beta advisory token allowance for an agentic loop, aren't available in Managed Agents. Claude Code and Cowork don't offer task budgets either. The `task_budget` setting belongs to the Claude Messages API, where it needs a supported model such as Claude Opus 5.6 and the `task-budgets-2026-03-13` beta header.